For $0 per month instead of the regular $20, a verified research group can give a member access to Claude Code, Cowork and Claude Science, along with plugins for scientific databases and skills. Shared projects, file creation, single sign-on (SSO), and central billing and administration are part of the same package, and the minimum purchase is 1 seat. That promotional price belongs to the Standard seat on Anthropic's Claude Team plan for scientists.